**Q: I fly a lot between cities that each have several airports, and sometimes two singles cost less than a round trip. Do I have to run all those combinations myself in LetsFG?**

You don't. LetsFG, the flight and hotel booking plugin in the Claude marketplace, describes this step of its flight search as opening the map. It considers every airport in both cities, the one you leave from and the one you arrive in. It also considers split tickets, meaning two separate one-way fares in place of a single return fare, in cases where the two one-ways beat the return. Both checks are part of the search that follows when you ask Claude for flights in plain words.